Last Tuesday's automated market summary read differently from the ones before it, and Lena, who manages the research tooling, wants to know which revision of the agent produced it. Her team has been keeping a spreadsheet of edit dates to guess at this. Claude Managed Agents (beta) records the answer on each deployment run, available from `GET /v1/deployment_runs`.

The run's `agent` field is a snapshot of the agent at fire time. It contains `type: "agent"`, the agent's `id` and a numeric `version`:

```json
{
  "agent": {
    "id": "agent_011CZkYqphY8vELVzwCUpqiQ",
    "type": "agent",
    "version": 1
  }
}
```

The snapshot is always fully resolved, because deployments pin an agent together with its version. Lena compares `agent.version` on Tuesday's run with the earlier runs to see whether a different version fired.